A biology graduate student, Tomasz, keeps his analysis scripts in git. He believes he changed a plotting script, so he asks Claude Code to save his work with a single command. The commit turns out to be empty.

He used `/commit` from Anthropic's Commit Commands Plugin, which drafts a message from staged and unstaged changes, stages the relevant files and creates the commit. The plugin's troubleshooting guide covers his case under the heading "`/commit` creates empty commit" and identifies the issue as "No changes to commit".

The guide's fix has two parts. Tomasz should make sure that the repository really has changes, either staged or unstaged, and he should verify that by running:

```bash
git status
```

If `git status` shows no changes, `/commit` has nothing to record. Once his edit appears there, he can run `/commit` again.